`uvicorn telecom.api.main:app` is the entry point for starting the API of the telecom example in Anthropic's anthropics/commerce-agents repository by hand. After `npm ci` has been run in `examples/`, the API and the two web apps can each be launched separately: the API on port 8002, the storefront on 3002 and the merchant portal on 3102.

```bash
uvicorn telecom.api.main:app --app-dir examples --reload --port 8002
(cd examples/telecom/storefront-web && npm run dev)     # :3002
(cd examples/telecom/merchant-web && npm run dev)       # :3102
```